**Worked example: storing and validating an MCP OAuth credential in a Managed Agents vault**

A developer using the Anthropic TypeScript SDK wants to put an OAuth credential for MCP (Model Context Protocol) into the beta Managed Agents API and then validate it. Credentials are nested under vaults, so a vault, the object that holds credentials, has to come first. In the snippets, `client` is an SDK client.

She starts with the vault:

```ts
const vault = await client.beta.vaults.create({ ...vaultParams });
```

That is POST /v1/vaults, and the result is a `BetaManagedAgentsVault`. Had she wanted an existing vault, `client.beta.vaults.list({ ...params })` (GET /v1/vaults) would return a `BetaManagedAgentsVaultsPageCursor`, and `retrieve(vaultID, { ...params })` would fetch one from /v1/vaults/{vault_id}. The vault namespace also offers `update` (POST on that path), `archive` (POST /v1/vaults/{vault_id}/archive) and `delete` (DELETE on /v1/vaults/{vault_id}). Of these, `retrieve`, `update` and `archive` return a `BetaManagedAgentsVault`, and `delete` returns `BetaManagedAgentsDeletedVault`.

With the vault's ID in `vaultID`, she adds the credential and lists the vault's contents:

```ts
const credential = await client.beta.vaults.credentials.create(vaultID, { ...credentialParams });
const page = await client.beta.vaults.credentials.list(vaultID, { ...listParams });
```

Both calls use /v1/vaults/{vault_id}/credentials. The POST returns `BetaManagedAgentsCredential`, and the GET returns `BetaManagedAgentsCredentialsPageCursor`.

Validation targets one credential, so the first argument changes to `credentialID`:

```ts
const validation = await client.beta.vaults.credentials.mcpOAuthValidate(credentialID, { ...validateParams });
```

The request is POST /v1/vaults/{vault_id}/credentials/{credential_id}/mcp_oauth_validate. Its return type is `BetaManagedAgentsCredentialValidation`, not the credential object.